**Showing agent alerts in a desktop app**

Jonas builds a desktop app for translators on top of the TypeScript Agent SDK. His users switch to other windows while the agent works, so he wants the agent's alerts to appear as pop-ups with a heading and a line of text.

The `Notification` hook event supplies that content. A hook callback registered for it receives a `NotificationHookInput`, identified by `hook_event_name: "Notification"`. The input carries a `message` string, a `notification_type` string and an optional `title`. Since `title` may be missing, Jonas falls back to `notification_type` for the heading, while `message` is always there for the body.

```typescript
function toPopup(input: HookInput) {
  if (input.hook_event_name !== "Notification") return;
  return {
    heading: input.title ?? input.notification_type,
    body: input.message,
  };
}
```

`HookInput` is the union of all hook input types, so the check on `hook_event_name` narrows it to the notification shape.